**I'm working a desk_agent total loss by hand, and the car had old damage that was never fixed. I figured I'd knock that off the final payout after computing the vehicle's value. Sound right?**

No, that would count it twice. Step 9.5 of the fictional Acme Insurance manual in Anthropic's desk_agent eval warns: "Prior damage is already inside ACV; do not subtract it again." ACV, the vehicle value used in the total loss test, is the market valuation, plus unscheduled aftermarket equipment with receipts (at most $1,000), minus 50% of the estimated cost of prior unrepaired damage. Half of that estimated cost comes off once, inside the ACV formula, and no further deduction for it follows.